**Questions to ask when the Claude API throttles you**

Has the organization hit a rate limit? Did usage jump steeply enough for ramp limits to apply, despite staying below the rate limits? Has this month's spending reached the usage tier's cap, or a spend limit on the Claude Code workspace? Has the organization's share of compile time for JSON output schemas run out? A yes to any of the five can produce the same HTTP status from the Claude API: 429, the status associated with `rate_limit_error`.